Consider a travel app in which users photograph a restaurant menu abroad and ask about the dishes in their own language. The job combines two skills: reading an image and working across languages. Image processing and multilingual tasks are both areas where Anthropic's current models excel, so the developer can build this on the Claude API with any model in the current lineup: Claude Haiku 5.5, Claude Sonnet 5.6, Claude Opus 5.6 or Claude Fable 5.2. These models take images as input and reply in text.